The Intuit QuickBooks Plugin for Claude supports people who manage more than one company. Such a user can switch between their companies within a single conversation with Claude, so bookkeeping work for one company and then another can happen in the same exchange, as the plugin's listing on claude.com describes.